A federation setup can look finished while no federation is happening. The Anthropic SDK may find a different credential, so the Claude API request from your Idira Secure Workload Access workload goes through, yet the Authentication events tab in the Claude Console records no Workload Identity Federation exchange. The setup counts as working when Claude replies and that tab shows a successful exchange. If only the reply is present, remove both `ANTHROPIC_AUTH_TOKEN` and `ANTHROPIC_API_KEY` from the workload's environment and try again.